**Does a null `mcp_probe` mean the credential passed?**

*In responses from the Claude API's beta `mcp_oauth_validate` endpoint, I've been using `mcp_probe == null` as my success test for vault credentials. Safe?*

No. The `mcp_probe` field holds details of the MCP probe step that failed, and it is `null` in two situations: the probe succeeded, or there was no access token to test. A credential with no stored access token gets the verdict `"invalid"` while `mcp_probe` stays `null`, so check the top-level `status` for success. When `mcp_probe` is present, its `method` field names the MCP method that failed, for example `initialize` or `tools/list`, which shows you at which step the probe against the MCP server broke down.